Keeping a thinking-off request valid on Claude Sonnet 5.5 means holding effort at `high` or below, never changing effort per message, and sending no `display`, `budget_tokens` or `block_binding` field alongside the thinking type. Breaking any of these rules gets a 400 from the Claude API. Too much effort (`xhigh` or `max`) produces the advice `Use effort 'high' or below, or enable thinking.`, and an effort change produces `messages.N: output_config.effort 'low' differs from the 'high' in effect before it; ...`. These are the limits of `thinking: {type: "between_tools"}`.